Two teams at a game studio share one complaint form. The accounts team wants deeper security checks and feedback while work is still in draft. The tools team only wants results sooner. Sven, who owns the pipelines, looks for settings that serve each.

The Claude Security GitHub Action, the CI form of the Claude Security plugin for Claude Code, has optional inputs that the sample workflow leaves commented out under the scan step's `with:` block:

```yaml
change_scan_effort: high
scan_drafts: "true"
model: opus
fast_mode: "true"
```

`change_scan_effort: high` searches harder, at a higher cost. `scan_drafts: "true"` also scans draft pull requests, which otherwise pass with no scan. `model` picks the model, with `opus` as the sample's example. `fast_mode: "true"` gives faster scans at a higher price.

Sven uncomments the first two in the accounts repository and `fast_mode` in the tools repository.